Monthly invoicing is a billing method for Claude Console organizations in which usage is billed in arrears, meaning after it happens, instead of through credits bought upfront. It applies to Console organizations that have an invoicing arrangement set up through Anthropic's Sales team. The Sales team is also the contact for organizations that need custom rate limits or hands-on support.